**Creating a Discord bot for a Claude Code session**

An open-source maintainer, Henrik, lives in Discord all day and wants to send requests from there to the Claude Code session on his desktop. He has no bot yet.

Claude Code's Discord channel does the job. A channel is an MCP server, installed as a plugin, that pushes messages into a running session; Discord is included in the research preview. Henrik prepares the bot in the Discord Developer Portal (https://discord.com/developers/applications):

1. Click **New Application** and name it.
2. In the **Bot** section, create a username.
3. Click **Reset Token** and copy the token.
4. In the bot's settings, scroll to **Privileged Gateway Intents** and enable **Message Content Intent**.

He then invites the bot to his server and, once the plugin is installed, passes the copied token to `/discord:configure <token>` in Claude Code.